For the Anthropic managed offering of Claude Models on Google Cloud, the Anthropic Ruby SDK has support in beta. An application needs two gems: `anthropic`, which contains the client, and `googleauth`. The workspace ID comes from the environment variable `ANTHROPIC_GOOGLE_CLOUD_WORKSPACE_ID` or from a `workspace_id:` argument at construction. The class to instantiate is `Anthropic::GoogleCloudClient`.

```ruby
# With ANTHROPIC_GOOGLE_CLOUD_WORKSPACE_ID set in the environment
client = Anthropic::GoogleCloudClient.new
```